Priyanka had already created a second checkout of her repository for a hotfix, as a git worktree, which is an extra working directory attached to the same repository. She wanted Claude Code to move into that one. Her disk also held old agent checkouts whose pull requests her team had long since squashed and merged.

Claude Code 2.1.105 (April 13, 2026) addressed both matters. It added a `path` parameter to the `EnterWorktree` tool, which switched the session into an existing worktree. The worktree had to belong to the current repository. Priyanka could tell Claude where the hotfix worktree was, and Claude could pass that location as `path`.

The same release improved the cleanup of stale agent worktrees. Worktrees whose PR was squash-merged were removed instead of being kept indefinitely.